**Two group-ish fields in our Admin API client, `group_id` and `group_type`, both came back missing after a version bump. Are they the same change?**

They are separate changes to different objects, and both arrived in Claude API version `2026-10-21`.

The first concerns RBAC (role-based access control) group members. Member objects stopped returning `group_id`, and so did the response you receive when you remove a member. Read `rbac_group_id` in both places.

The second concerns rate limits. Organization rate-limit entries and workspace rate-limit entries stopped returning `group_type`, as did the response to setting a workspace's rate limits. Read `group.type` in all three places.

Remember the responses to those two actions, removing a member and setting limits, as well as the member and rate-limit entries themselves.